**Are an Access bundle's plugins read-only in the Claude Tag API?**

*I want to see which GitHub repositories and plugins a bundle holds, and swap them out when our teams reorganize. I suspect I can look but not edit.*

You can do both. On December 3, 2026, the Claude Tag API gained endpoints to read and to replace the GitHub repositories in an Access bundle, and likewise to read and replace the bundle's plugins.

The endpoints were released in beta for Claude Enterprise organizations, and requests to them use this beta header value:

```
experimental-claude-tag-2026-10-21
```

Since the write operation is a replace, reading the current repositories or plugins first shows you what you are about to change.